Who must approve a DMCA takedown depends on the user's own practice profile, the setup file recording their enforcement posture and approval matrix. The name comes from the "DMCA takedown (ordinary)" row of the Approval matrix under Enforcement posture, and it is displayed together with whichever of the profile's automatic escalations apply to the matter. Both items appear in the loud gate, the pre-delivery warning of the takedown skill in Anthropic's claude-for-legal ip-legal plugin.